**Comparing two pages side by side with Claude's browser use tool**

Picture Claude checking a pricing page against a documentation page through the Claude API's browser use tool (`browser_toolset_20260801`). Getting a fresh, active tab needs no arguments, and the member for it is `new_tab`. Asking which tabs exist also needs no arguments and goes through `list_tabs`. Returning to the earlier page means naming the tab to activate, so `switch_tab` has a mandatory `tab_id`. Getting rid of a finished tab likewise means identifying it, which is why `close_tab` cannot be called without a `tab_id` either.